Claude is more powerful when it has direct access to the systems a person works in, and that person decides what permissions and access Claude gets. For a Claude Cowork task such as drafting a campaign brief, the way to give Claude a tool is to add a connector, repeating the step for every tool Claude is meant to use.